# Design note: handling session history around the prompt cache in Claude Code

**Background.** Claude re-reads a session's earlier conversation on each turn. The prompt cache makes that re-reading cheaper: it is discounted while the cache is warm and charged at full price after the cache expires. How long the cache lasts depends on how you use Claude Code.

| Setup | Cache lifetime |
| --- | --- |
| Subscription | About an hour |
| API key, cloud provider, or usage credits | Five minutes |
| Subagents | Five minutes, unless you change it |

**Option 1: drop the history.** Between unrelated tasks, run `/clear` so the new task stops paying for the old one's conversation. In the terminal you can pass a name, as in `/clear oauth-migration`, which names the session being left and makes it easy to find in `/resume`.

**Option 2: summarize it yourself.** `/compact` takes a focus, for example `/compact keep the API changes and the test commands`. Summarizing requires reading the whole conversation, so on a long session the command is itself a large request. Timing matters, because it is costlier still once the cache has expired.

**Option 3: let Claude Code summarize during a pause.** On the one-hour cache, Claude Code can compact an idle session that holds about 200K tokens or more, and you then continue from a summary.

**Decision.** Use `/clear` or a fresh session whenever the history is no longer needed, since starting fresh costs less than continuing from an idle-session summary. Use `/compact` with a focus when the same task continues, and run it before stepping away, while the cache is warm. That timing matters most on an API key, cloud provider, or usage credits, where the window is five minutes.